**Briefing for procurement officers: buying Claude for Government**

*Status.* Anthropic declared Claude for Government generally available to federal and state agencies on September 30, 2026. The platform had been in public beta since July.

*Contracting path.* Procurement officers can contract with Anthropic directly and award on general-availability terms. An agency does not need a separate relationship with a cloud provider in order to get started.

*Pricing model.* Claude for Government charges no seat fees. Agencies pay for usage, and they pay for it in fixed increments. A hard not-to-exceed cap sits on that usage, so spend does not go beyond the amount that the agency has obligated.

*Documentation.* Anthropic makes its FedRAMP Secure Configuration Guide available through Anthropic's trust center. FedRAMP is the Federal Risk and Authorization Management Program.

*Requesting access.* Agencies that are new to the platform can request access at claude.com/solutions/government.

*Short answers to likely questions:*

- Who is the counterparty? It can be Anthropic itself, since direct contracting is available.
- Must a cloud-provider relationship be arranged first? No, a separate one is not needed to begin.
- Is there a fee for each seat? No, payment is for usage in fixed increments.
- Can spend run past the obligated amount? Anthropic says the hard not-to-exceed cap keeps spend from exceeding it.
- Which agencies are eligible? General availability, as announced on September 30, 2026, covers federal and state agencies.